Install only from trusted sources, treating the download like any other code placed on a computer: that is Anthropic's warning to anyone adding TypeScript customizations to Claude Code. The reason is access. These customizations, called mods, have no sandbox around them, and whatever Claude Code itself can reach on the machine, an installed mod can reach as well.